**Q: Our operator sent a new key set for the self-hosted Claude Managed Agents deployment. I pasted it into the Keycloak identity provider. Done?**

Two steps remain, and the update should happen immediately. Keycloak holds the deployment's key set in two places when it accepts workload authorization grants: the **JWT Authorization Grant** identity provider, in **Validating public key**, and the deployment's client, on its **Keys** tab as a **JSON Web Key Set**. Replace the set in both.

After that, open the **Settings** tab of the deployment's client and click **Save**. If you skip the save, a key that was removed from the set can continue to work.